**Do retention rules depend on which model I call, or is it one rule per org? Asking about Anthropic managed Claude on Google Cloud.**

The model matters. Claude Models on Google Cloud (Anthropic managed) uses the Claude API's data retention policy, and that includes the policy's model-specific requirements.

The case to know about is Covered Models, a group that includes Claude Opus 5.6. These models require 30-day data retention unless your organization qualifies to use them under zero data retention (ZDR). As a result, an organization can hold a ZDR arrangement that doesn't reach every model it calls. Your Anthropic account representative can tell you whether your organization qualifies for Covered Models such as Claude Opus 5.6 under ZDR.